A developer maintains a Go layer that fills in defaults before a video game's dialogue requests go to the Claude API. To learn whether the caller already supplied a value, she has written a separate emptiness check for each field type, and the list keeps growing.

The Anthropic Go SDK offers one function for the job: `param.IsOmitted(any)`, from `github.com/anthropics/anthropic-sdk-go/v2/packages/param`. It confirms the presence of any request field tagged `omitzero`. That tag covers `param.Opt[T]` fields (most optional primitives), maps, slices, string enums such as `Model`, and structs other than `time.Time`.

The same function checks request unions, which are structs with one `Of`-prefixed field per variant. Passing a variant field shows whether it is set:

```go
param.IsOmitted(params.Model) // params is an anthropic.MessageNewParams
param.IsOmitted(tool.OfTool)  // tool is an anthropic.ToolUnionParam
```

Required primitives such as `MaxTokens` don't carry `omitzero`, and their zero value is sent.